**When `evals/` already belongs to another tool**

A Claude Code plugin whose `evals/` directory is occupied can keep its cases, results and `init` output somewhere else. For a lasting choice that all collaborators and runs share, add `"experimental": { "evals": "quality/evals" }` to `plugin.json`. For a one-off choice, name the directory on the command line, giving it to `claude plugin eval init` as well as `claude plugin eval`. The command-line value wins over the manifest if both exist, and the flag that carries it is `--eval-dir`:

```bash
claude plugin eval . --eval-dir quality/evals
```